A figure such as 86.6% for $0.84 USD, reported for Claude Opus 5.5 at `medium` effort, needs its test conditions to be read correctly. The dollar amount is the cost of one attempt. The percentage is the share of attempts solved, with grading done by the tests that belong to each repository. A plain API agent did the work under an output cap of 128,000 tokens. These conditions describe the API figures from Anthropic's internal agentic-coding benchmark, which has 370 repository tasks.